Structural engineers at a bridge-inspection firm draft reports with a tool that has accumulated several Opus versions over time, all called through Amazon Bedrock's `bedrock-runtime` endpoint. The maintainer plans to show what the model is working on during long waits and needs to know which versions are safe to switch.

The matching feature is thinking titles: short status lines on a streamed Messages API request that sets `thinking.display` to `"titles"`. On `bedrock-runtime` they are in beta for seven Opus models, in two groups:

* **No header warning:** Claude Opus 5.6, Opus 5.5, Opus 5, Opus 4.8 and Opus 4.7.
* **Header warning:** Claude Opus 4.6 and Opus 4.5, which might reject `thinking-display-titles-2026-12-01` with a 400 error.

For Opus 4.6 and Opus 4.5 the maintainer adds a fallback. When the rejection occurs, the tool omits the header and uses another display value.